**Q: I'm looking at the email-agent demo for the Claude Agent SDK. How many kinds of WebSocket messages do I have to handle for the one-click actions?**

Four. The Actions Specification (v2) of the email-agent demo, in Anthropic's claude-agent-sdk-demos repository, defines three messages that go from server to client and one that goes from client to server. Actions here are specific operations that a user triggers with a click in the chat interface.

The server sends `action_templates` (the available templates), `action_instances` (actions the agent generated in the conversation) and `action_result` (the outcome of an execution). The client sends only `execute_action`. Each message carries its name in a `type` field, so your client needs three handlers for actions and your server needs one.